A developer who keeps a finished Claude plugin in a private repository has a step left before it can be listed: making that repository public. The host matters too, because the plugin folder has to be in a repository on github.com. Both requirements come from Anthropic's directory, which reads submitted plugins from GitHub repositories and needs the repository to be public before a listing goes live.